**`seed.py` in the Archil EDGAR demo**

`seed.py` fills the disk for the Archil EDGAR demo (anthropics/claude-quickstarts), using one sandbox with an exclusive mount. Besides three quarterly SEC series, it loads EDGAR's two bulk indexes: `submissions.zip`, every company's complete filing history in about a million JSON files (5 GB), and `companyfacts.zip`, every XBRL financial fact in 20k files (18 GB). The full load is about 70 GB and takes an hour or two. Re-runs fetch only missing quarters, and `EDGAR_FROM=2021q1` cuts the quarterly series to five years. Set `SEC_USER_AGENT` in `.env`, because the SEC requires a `User-Agent` naming you on every download.